**Q: Where does MagicSchool's founder think AI in schools is headed?**

Adeel Khan, founder of the Claude-powered K-12 platform MagicSchool, believes AI can help solve the "intractable problem" of teacher burnout while empowering students to pursue their passions. In Anthropic's case study he envisions a shift from traditional standardized experiences to more meaningful project-based learning, asking, "What if we asked students to do things that were more tangible and relatable so they build a portfolio of real-world achievements in school?" His team is building for a future in which students can use AI to explore complex topics, create ambitious projects, and even produce professional-quality work while still in school.